# Troubleshooting: Claude Code can't restore a previous Remote Control session

Remote Control is the Claude Code feature that connects claude.ai/code or the Claude mobile app to a Claude Code session running on your own machine. It is available on Pro, Max, Ultra, Team, and Enterprise plans and does not work with API keys.

**Message**

```text
Previous session is unavailable — run /remote-control to start a new one
```

**When it appears**

You can see it after resuming a conversation with `claude --resume` or `claude --continue`. It can also show up after a disconnect, when Claude Code reconnects on its own.

**What it means**

Claude Code tried to bring back the Remote Control session it had before and could not. It then stopped and did not create a replacement by itself. The local session in your terminal is still running, only without Remote Control.

**Fix**

At the Claude Code prompt, run:

```text
/remote-control
```

The command starts a new Remote Control session under whichever login is current.

**Side effect to expect**

If you run `/remote-control` after this message without restarting Claude Code first, the conversation's earlier messages are left out of the new session. A phone or browser that opens the new session will not have that history.

**A related message**

```text
Remote Control could not verify the signed-in account — run /remote-control to reconnect
```

Although the wording differs, the remedy is identical. Run `/remote-control`, and Claude Code starts a new Remote Control session under the current login.